**My MCP tunnel on Claude Platform won't connect at all. Where do I start?**

Start with the cloudflared logs. In an MCP tunnel stack (MCP tunnels on Claude Platform are in research preview), a request can fail at three layers, and you diagnose them in order: the outbound connection to the tunnel edge, the inner TLS from Anthropic to your proxy, and then routing and IP validation toward your upstream MCP server. A tunnel that won't connect points to the first layer, which is why cloudflared's output comes first.

Two causes are common. One is a `TUNNEL_TOKEN` that is missing, expired, or copied incorrectly. The other is a firewall blocking outbound TCP/UDP on port 7844 to the tunnel edge.